**Troubleshooting a stalled Claude rollout**

**Symptom: IT enabled Claude and emailed everyone, but little happened.**
Launch was mistaken for enablement. Flipping the switch and sending an email is not a rollout. Run it as a program that requires change management.

**Symptom: people tried Claude once and were unimpressed.**
This is first-impression failure, the result of unguided experimentation. Curate starter use cases for each role, and have champions (enthusiastic adopters who lead their peers) run the first sessions.

**Symptom: usage consists of short prompts, and nobody has connected a tool.**
Users are in the chat trap, defaulting to brief prompts without connectors, the feature that gives Claude access to tools such as Google Drive or Slack. Demonstrate delegation next to chat, and push people to authenticate connectors when those are provisioned.

**Symptom: users attended training but cannot apply it.**
Make training hands-on-keyboard when possible, and design it with reference to Anthropic's research-backed AI Fluency principles. Follow the natural progression. Activation comes first and takes every user to one successful task with a connector. Competence with skills (task instructions for Claude) and plugins (bundles of skills and connectors) follows, and finally Claude runs workflows for users automatically.

**Symptom: launch-day settings have never been touched.**
Configuration is being treated as permanent. Revisit connectors and governance posture, meaning how freely skills and plugins are created and shared, using evidence from real usage. A working proof point lowers the risk of the next approval more than one more security review would.

**Symptom: reports show only logins and hours saved.**
Decide what ROI on Claude means for the business. Alongside productivity figures, define outcome-based measures, including net new work completed and qualitative feedback on use cases.